**Short simulations, long simulations**

Circuit designers consult a review assistant on Claude Fable 5.2, then run a simulation before replying. Quick checks take about six minutes, while one team's full thermal runs take around 45 every time.

On Claude Fable 5.1 and Fable 5.2, pause length decides the prompt cache setup. For pauses of minutes, the preferred option is the 5-minute cache kept warm with keep-alive requests, which replay the previous request with `max_tokens: 0`. For pauses approaching an hour, with few going beyond it, the 1-hour duration fits.

In Anthropic's Fable 5.2 tests, keep-alive requests cost about 4.5% to 19% less than the 1-hour cache, with 10% of turns paused and with a 6-minute pause before every turn. The 1-hour cache won only with a 45-minute pause before every turn, by about $0.12 USD on a session of 5 bug reports.